On delivery, Anthropic's API adds the per-signal path `/v1/traces` to a telemetry destination's base URL, which is why that path is left out of the configured address. A prefix in front of it, `/otlp` for instance, is permitted. Some OpenTelemetry collectors receive traces on a different path, and those need `traces.endpoint_url` set in addition. These rules govern `endpoint_url` on the Anthropic Terraform provider's `anthropic_telemetry_destination` resource.